Noor likes a project-tracking service that another company runs, and over a weekend she wrote a server that calls that company's API so Claude can read her tickets. It's hosted on her personal domain, and she has no arrangement with the company. She wonders whether it could go into Anthropic's directory as an MCP connector, a server that exposes tools to Claude.

The criterion to check is API ownership. A server submitted to the directory must call the author's own first-party APIs, or APIs that the author legitimately proxies. The MCP server domain should also match the author's service.

The tracker's API isn't Noor's, so her server qualifies only if she legitimately proxies it. Her employer's situation is simpler: a connector for its own inventory product calls first-party APIs, and it should be served from a domain that matches that product.